**Decision guide: does the Helix GenoSphere plugin for Claude fit your question?**

The checks below rest on what the Claude marketplace listing says about the Helix GenoSphere plugin and the dataset behind it.

**Is your question about genetics across a large population?** The listing calls the plugin a window into "population-scale genomics". It puts the Helix GenoSphere™ dataset at more than 500,000 participants whose exomes (the protein-coding parts of the genome) have been sequenced, and it describes the dataset as growing.

**Do you want a dataset that pairs genetic and clinical information?** Helix GenoSphere™ is described as a research clinico-genomic dataset. Its participants have linked longitudinal EHR data, that is, electronic health records that follow them over time.

**Is your genomic question one of the supported kinds?** The plugin fits if you want carrier counts at the level of a gene, if you want to query pathogenic (disease-causing) variants, or if you need to determine which target genes sit on curated panels.

**Do you need to add or change data?** The plugin does not suit that purpose, because the listing describes it as read-only. It is for querying the dataset.

**Do you lack database skills?** The listing states "no SQL required". SQL is the query language commonly used with databases, and someone who has never written it can still use the plugin to ask for a gene's carrier count from within Claude.